Marco manages Macs for a design agency and built the configuration profile for Claude Desktop on third-party (3P) by hand. To keep it tidy, he split the single sign-on settings for the agency's LLM gateway into several separate dotted keys. Now every designer's sign-in page says `This server isn’t set up for sign-in`.

His tidy layout is the likely cause. That message almost always means `inferenceGatewayOidc` is missing or isn't valid JSON, and writing it as separate dotted keys instead of one `inferenceGatewayOidc` value is one way to end up there. The app can't read the setting and treats the gateway as the sign-in server.

Marco has two ways to repair it. He can re-export the configuration from the in-app configuration window, or he can copy the `.mobileconfig` example provided for the single sign-on configuration keys.